An agent in the Claude Managed Agents beta can have the ability to start workflow runs even though nobody asked for it. That happens when the agent was created as `multiagent_20261001`, or changed over to that type, and the request either said nothing about workflows or gave a null value. A later update carrying the null value has the same effect. The cause is the default of the `workflows` setting: dynamic workflows are enabled on this type, and `workflows: null` selects that default.